# Code review: running strict tool calls on Claude Sonnet 5.5

**Context.** A pull request adds an agent loop that calls the Claude API with Claude Sonnet 5.5 and marks its tools with `strict: true`, the setting for strict tool use, which enforces a tool's schema through the same grammar pipeline as structured outputs. The author cites several parts of Anthropic's documentation in code comments. Claude Sonnet 5.5 belongs to the earlier group of models: Claude Mythos Preview and every model numbered 5.5 or lower.

**Comment 1.** The error handler is modeled on "When a call doesn't match" from Strict tool use. That part describes only models later than Claude 5.5, as does "Streaming strict tool calls." Please remove both as justification for this code. Keep following the warning in Strict tool use about when to run tool calls, since it applies to all models.

**Comment 2.** The retry logic points to "A strict tool call is missing or cut off" in Troubleshooting structured outputs. Most of that entry concerns later models only. One piece of advice carries over to Claude Sonnet 5.5: run tools only when the stop reason is `tool_use`. The loop currently executes any call it finds, so add a check on `stop_reason` first.

**Comment 3.** The stream parser follows the notes on strict tool inputs in Streaming messages and in Fine-grained tool streaming. Those notes are also limited to models later than Claude 5.5, so they cannot be used to predict how Claude Sonnet 5.5 delivers tool input.